**Q: We're on GitLab. I assume Claude Code's `--from-pr` flag only takes github.com links, so it's no use to us?**

A: That stopped being the case in Claude Code 2.1.119. The release extended `--from-pr` to accept GitLab merge-request URLs, Bitbucket pull-request URLs, and GitHub Enterprise PR URLs, so a GitLab merge-request link works. Version 2.1.119 also changed how shorthand references are linked: `owner/repo#N` links in Claude Code's output use the host of your git remote. Before that change, those shorthand links always pointed at github.com regardless of where the repository was hosted.